A blind web developer works in VS Code with VoiceOver. Just as Claude's final answer was being read aloud, an announcement that Claude was ready would interrupt it, and he had to go back to hear the rest. Agent status updates were also spoken twice.

Both problems fall under screen reader support in the Claude Code extension for VS Code, which Claude Code 2.1.336 improved on December 3, 2026. The announcement "Ready for your input." stopped cutting off Claude's last reply in VoiceOver. In the extension's new look, an agent's state stopped being announced twice.

Updating the extension to 2.1.336 or later gives him the first fix. The fix for duplicate agent announcements applies to the new look.